**Tool search in the Claude Agent SDK**

Tool search is the Claude Agent SDK feature for scaling to many tools. It loads tools on demand. It is the option to reach for when an application has grown a large collection of custom tools, the functions you define with `@tool` in Python or `tool()` in TypeScript for Claude to call during a conversation.